**The first call on `$` in a Claude Code mod test**

`$` is the first argument of a test body in `claude-code/testing`, the TypeScript kit run by `claude plugin test`, and tests use it to fire events, as in `$.tool.call`. The kit loads every mod at the test's first call on `$`. If a policy mod (a mod listed in `prependPlugins` that can refuse others before they load) stops another mod, that first call throws. The error message names both mods: with the example policy mod, it mentions the stopped `runner` and `acme-guard`, which stopped it.